**Aren't "Claude in Amazon Bedrock" and "Claude Platform on AWS" just two names for one product?**

They are separate offerings, announced a few weeks apart in spring 2026. Claude in Amazon Bedrock opened to all Amazon Bedrock customers on April 16, 2026, with access through the Messages API endpoint at `/anthropic/v1/messages`. Claude Platform on AWS launched on May 11, 2026. It brought the Claude API to Anthropic-managed infrastructure that you reach through AWS, with AWS billing and IAM authentication (AWS's identity and access management). When a colleague says "Claude on AWS," ask which one is meant: the Bedrock endpoint or the Anthropic-managed platform.